Smart reports and surveys are two Claude Enterprise Analytics features that show what spend is going toward. Claude writes smart reports from a sample of a team's sessions, laying out workstreams and types of output with spend attached to each at list price. They are off by default, and they aren't designed for, and shouldn't be used for, evaluating individual performance or making employment decisions. Surveys are short questions that an admin creates in Analytics and members answer inside Claude, describing what they use Claude for and what it is worth to them.